To complete tasks for users, agents that Datadog built on Claude Managed Agents sign in to the company's own MCP server. They do so under an open OAuth-based standard in which each agent receives its own short-lived credential from its platform and no key is shared. That standard is Workload Authorization Grant (WAG), and Anthropic reported this use by Datadog on December 8, 2026.